**Example of a multi-step task: interview notes**

A multi-step task in the unified Claude experience, where chat and Claude Cowork share a single conversation, can start from attached files. For example, a user attaches notes and asks, "Go through these five interview notes and pull out the top themes, with a quote for each." Claude reads all five and replies with a list of themes, each backed by a quote from the notes.